**The `compact_20260112` edit**

`compact_20260112` is the edit type that turns on server-side compaction in the Claude API. It goes in the `context_management.edits` array, the same array that holds context editing edits such as tool use clearing. After the conversation crosses the token threshold, the API summarizes older turns in place.

```python
context_management = {"edits": [{"type": "compact_20260112"}]}
```

Compaction is a beta feature; in the Python SDK the value is passed to `client.beta.messages.create` with the `context-management-2025-06-27` and `compact-2026-01-12` betas.